Setting up, starting or debugging one of the self-hosted sandbox poller demos for Managed Agents calls for a list of steps in order, and understanding why a demo is built as it is calls for a design description. The anthropics/claude-quickstarts repository keeps these apart. Design lives in `README.md` files, one at the top of `managed-agents/self-hosted-sandboxes/` and one per demo. The procedure for `docker/`, `docker-memory/`, `archil/` and `openshell/`, where a host process polls for sessions, is kept in the runbook `managed-agents/self-hosted-sandboxes/CLAUDE.md`.